A brand protection manager works for a company that prefers caution before accusing anyone of copying, and where different people approve different kinds of letters. He wants drafting tools to start from that stance without a reminder each time.

The IP Counsel Plugin in Anthropic's claude-for-legal repository captures this during setup as the enforcement posture. It asks where the user falls on the aggressive / measured / conservative spectrum for sending assertion letters, and it asks who approves sending each letter type. He would answer conservative and name the approver for each type.

The answer matters because the posture flips the defaults of three skills: cease-and-desist, takedown and infringement-triage. A company that answers aggressive and one that answers conservative therefore begin from different defaults in those same three skills. Setup runs through `/ip-legal:cold-start-interview`, which can also be re-run.